Claude Managed Agents is available in beta on two platforms: the Claude API and Claude Platform on AWS. The Console agent builder, the visual interface in the Claude Console for creating, configuring and testing these agents, carries beta status too. That status holds on every model, whichever one a developer picks for the agent.